The screen-share subscription guide in the Zoom plugin's Video SDK skill for Windows carries a warning about frame size in its raw data example. Raw share frames, the shared-screen images that an app receives to process itself, can be large, with 1080p and 4K named as examples. The guide therefore advises processing them efficiently or queuing them for asynchronous processing. The advice sits as a comment inside the `onRawDataFrameReceived` callback:

```cpp
// Share frames can be large (1080p, 4K)
// Process efficiently or queue for async processing
```